**Q: My connector works fine technically, but results swing a lot depending on how each person phrases their request. What should I add to my Claude plugin?**

Add skills. With only an MCP connector, Claude has to infer your workflow from the names of your tools, so usage follows however each user happens to prompt. Skills are the part of a Claude plugin that teaches Claude your workflows, and they belong in the plugin whenever you want your product used the way it was designed to be used. Put three things in them: the sequence of steps to follow, the defaults to apply, and a description of what good output looks like.